Application code has no way to read the advice that an advisor model gives Claude Sonnet 5.6, because the Claude API returns it in encrypted form. This holds for requests that use the advisor tool, which is in beta, with Claude Sonnet 5.6 as the requesting model. In the response, the encrypted advice appears as a block called `advisor_redacted_result`.